**Confirming that Claude Code sees an MCP server's skills**

Two signs show a developer that an MCP server's skill list has reached Claude Code: **Protocol** reads 2026-07-28, and **View skills** is present. If a particular skill is absent, the debug log gives the names of dropped entries. Both signs appear after selecting the server, such as one added under the name `docs`, from the command typed at the Claude Code prompt:

```text
/mcp
```